**The `--bare` mod refusal**

One of Claude Code's refusal messages for mods starts with this text:

```text
installed plugins that are not managed load no hooks module in this mode (--bare)
```

It means that you started Claude Code with the `--bare` flag. Like the other refusal messages, it appears in the debug log following `hooks module`, the mod's name, and `not loaded:`, and it explains why that mod's hooks module didn't load.